Which client is being targeted? That is the first question Claude should ask when walking someone through the TypeScript MCP server for Claude Managed Agents in anthropics/claude-quickstarts, because the answer picks the checklist. A claude.ai user goes through HTTP, deploy and connector steps, while a Claude Desktop or Claude Code user takes the stdio route. The project's CLAUDE.md gives this instruction and points Claude to `./skill.md` for the walkthrough.